**`session.status_idle` and its stop reason**

`session.status_idle` is the event a managed agent session on Claude Platform emits when the agent has stopped and is waiting for input. It does not necessarily mean the work is done, so check `event.stop_reason.type` first. The value `end_turn` means the agent finished its turn or you interrupted it, while `requires_action` means a tool call needs an answer from you. In Python:

```python
# inside: with client.beta.sessions.events.stream(session_id=session.id) as stream:
for event in stream:
    if event.type == "session.status_idle":
        if event.stop_reason.type == "end_turn":
            break
        elif event.stop_reason.type == "requires_action":
            print("A tool call needs an answer")
```